**quote-build with and without connected systems**

The `quote-build` skill belongs to Claude for Manufacturing, a twelve-skill plugin published in the anthropics/claude-plugins-official GitHub repository. The plugin's README calls it a reference implementation, provided as is without warranty, closed to contributions and not actively maintained or monitored. It also says that eleven of the twelve skills work without connectors, because scheduled exports such as a folder of CSVs can run them.

*Without any connector.* `quote-build` requires none. It can produce a make-to-order quote from the intake form and pasted cost figures, laid out on the plant's own template.

*With systems available.* The skill reads each of these for a specific purpose:

| System | What quote-build reads |
|---|---|
| NetSuite, Infor M3, or any ERP mapped into the dataset | Standard cost, actual cost on closed work orders, purchase prices |
| Microsoft 365 | Prior quotes and templates |
| Planning export | Shop load |
| Autodesk Fusion, where connected | CAM-derived hours |

An ERP is the plant's enterprise resource planning system, and the two named ones are not read identically. Each standard cost comes from the field that the plant profile's cost map names, and a field whose value equals the sell price is never accepted as a cost. Infor M3 gives no standard cost, so the skill uses last purchase price first for that system.

Shop load arrives as a file rather than through the ERP: a CSV or XLSX planning export placed in the Microsoft 365 folder. The skill tells Claude to check the promised delivery date against that real load before committing to it, and its instruction is "Never quote a date blind."